**Q: Has Anthropic built any ready-made Claude skills for finance, and why would valuation work be a good fit?**

Yes. Anthropic released a set of pre-built skills for common financial workflows, and comparable company analysis, a standard valuation method, is among them. In its December 2025 article on skills and Model Context Protocol (MCP) servers, Anthropic describes analysts spending hours on this work: pulling financial metrics from multiple sources, applying the same valuation methodology, and formatting outputs to meet compliance standards. It calls the work repetitive, error-prone and the kind of workflow that benefits from skills and MCP working together, with MCP servers providing access to the tools and the skill defining what to do with them.